While wrapping HTTP calls in a small internal client, a backend developer at an architecture firm reaches the part that pulls his company's Claude session list. The client needs a default set of headers, and he is unsure which API version value to put there.

For the List local sessions endpoint of the Claude Compliance API, `GET /v1/compliance/apps/sessions/local`, the header is named `anthropic-version` and takes a string. The example request sets it to `2026-10-21`, next to the bearer header that carries the compliance API key:

```bash
curl https://api.anthropic.com/v1/compliance/apps/sessions/local \
    -H 'anthropic-version: 2026-10-21' \
    -H "Authorization: Bearer $ANTHROPIC_COMPLIANCE_API_KEY"
```

He copies `anthropic-version: 2026-10-21` into the client's headers exactly as written. The version travels as a header, separate from the optional query parameters `created_at`, `updated_at`, `limit` and `page`.